**Choosing between video frames and screen share frames in Zoom raw data**

Two kinds of raw frames can be requested from the Zoom Meeting SDK, according to the Zoom plugin's Windows guide in anthropics/knowledge-work-plugins. Screen share frames are selected with `RAW_DATA_TYPE_SHARE`, which the share capture example passes to the renderer's `subscribe()` call along with a user ID. Video frames are selected with `RAW_DATA_TYPE_VIDEO = 0`. These are the two values listed for the `RawDataType` enum.

```cpp
err = g_shareRenderer->subscribe(userId, RAW_DATA_TYPE_SHARE);
```